**Do spend limits count one-hour cache writes correctly?**

*We just enabled the one-hour prompt cache on our Claude apps gateway. I figured cache writes cost the same either way, so spend limits don't care. True?*

No, one-hour prompt cache writes cost more than five-minute writes. The gateway's spend limits count that higher rate only when the gateway server runs Claude Code v2.1.286 or later.

That is a newer version than the cache keys themselves need. `promptCacheTtl` and `subagentPromptCacheTtl` work with v2.1.242 or later on the gateway server and on clients, so a server between v2.1.242 and v2.1.286 can accept the keys while its spend limits don't count the higher rate. Upgrade the gateway server to v2.1.286 or later to have it counted.